# Recipe: A Color-Coded Claude Code Session for Browser Testing

This recipe suits a developer who keeps two Claude Code sessions open, one for server code and one for checking web pages through Claude in Chrome.

**1. Start with Chrome integration.** The `/claude-in-chrome` skill is available when Chrome integration is enabled for the session, or when Claude Code can offer to install the extension. One way to enable integration is at launch:

```
claude --chrome
```

**2. Tell the sessions apart.** Give this session's prompt bar its own color:

```
/color orange
```

The setting applies to the current session. Besides `orange`, you can choose `red`, `blue`, `green`, `yellow`, `purple`, `pink`, or `cyan`. Leave the argument off for a random color, or pass `default` to reset. With Remote Control connected, claude.ai/code receives the same color, and `/color` also works in non-interactive mode (`-p`).

**3. Move to the front-end directory.** If you launched from the repository root, `/cd <path>` relocates the session to a new working directory and keeps the conversation. Type part of the path to see matching directories, then press `Tab` to accept a suggestion.

```
/cd web
```

**4. Hand Claude a browser task.** The skill carries out work in your browser, such as testing a page, filling a form, or reading console logs:

```
/claude-in-chrome fill in the signup form and read the console logs
```

**5. Use the other command for settings.** `/chrome` configures Claude in Chrome settings, while `/claude-in-chrome` is the one that takes a task.